**Decision guide: a DM or a channel in Claude Tag?**

Claude Tag offers two places to bring work to Claude: a direct message (DM), where Claude acts as an extension of you, and a channel, where it acts under its own name. These questions sort most tasks.

*Should Claude act under your account and in your tools, on something only you will see?* Start in a DM.

*Is the work unfinished, or the question one you would rather not post in a channel?* Choose a DM. It is the easiest place to try things, such as shaping a draft before anyone reads it, and it is not visible to any channel.

*Do you want scheduled output with yourself as the only reader?* Set up a routine in a DM. A routine is scheduled work, such as a morning brief, and one created in your DM posts to you alone.

*Does the answer depend on a system connected to a team channel, such as the CRM or the tracker?* Ask in that channel. A channel's connections stay with the channel, so those systems are unavailable in a DM and questions about them get thinner answers there.

*Will a colleague need to see the work or carry it on?* Ask in a channel. Nobody else can add what they know to your DM, correct Claude's answer, or take over the task while you are away.

Doing the work in a DM and pasting the result into a channel afterward is only a partial substitute. Colleagues can then read and correct the result, but the correction happens where Claude does not learn from it.